Sub-agent coordination is how Claude Cowork handles complex work: Claude breaks it into smaller tasks and coordinates parallel workstreams to complete them. Cowork also supports long-running tasks, so complex work can go on for extended periods without conversation timeouts or context limits interrupting progress. Both are capabilities of Cowork, which is available on the paid Claude plans (Pro, Max, Ultra, Team and Enterprise).